A developer running a recipe-substitution chatbot on the Claude API shortens its prompt to make replies arrive sooner. The bill does not rise, so she plans to merge the edit without testing, reasoning that a change with no price attached has no downside.

That reasoning mixes up two things. In Claude API latency optimization, "adds no cost" describes dollars only. A change that costs nothing extra can still alter what the model answers, so it is not automatically free or safe. The same caution covers caching, streaming and limits, because every workload differs.

She should run her eval, the project's set of quality test tasks, on the current prompt and the shorter one in the same run, timing both. The edit counts as a win when quality held and the wait fell on her workload. Without an eval, the edit stays a proposal and its timing is labeled "quality not checked".